At a weather-alert startup, a colleague swapped some cloud permissions after the storage test had passed. The developer assumed the earlier pass still counted, until Claude Console refused the bucket.

With customer-owned storage in Enterprise Frontier Safeguards (EFS, beta), a workspace's Sealed Safety Data goes to an Amazon S3 bucket in your own account. Passing **Test setup** isn't the last check: the first time you select the bucket for a workspace and save, Anthropic repeats those checks.

A check can then fail because something changed after the test passed: a bucket setting, the bucket's KMS key, an IAM role, or an AWS organization policy. It can also fail because another Anthropic organization has used part of the setup or, if the roles have fixed names such as `anthropic-efs-ingest`, the same AWS account. This developer should start with the changed IAM role.